**Keeping generated slides on brand**

Noor manages brand standards at an architecture firm. She spends hours repairing slides that staff paste in with the wrong typefaces and colors, and she worries that AI-generated slides will add to the pile.

Claude for PowerPoint respects the deck's template. It reads the slide master (the base design that the slides inherit), along with the layouts, fonts and color scheme, and it uses them consistently in the slides that it produces. Staff who work inside the firm's template get output built from those elements.

A check is still needed in some cases. For complex or heavily customized templates, users should always verify that the output matches their organization's brand guidelines. Noor's template is heavily customized, so she asks staff to compare Claude's slides against the firm's guidelines.